**`code_execution_20260120` and `code_execution_20260521` as caller values**

`"code_execution_20260120"` and `"code_execution_20260521"` are both accepted in `allowed_callers`, the Claude API tool definition field that says which contexts can call a tool. For programmatic tool calling, where Claude's code calls your tools from a code execution container, the two strings are interchangeable. A request that uses either code execution tool version satisfies tools that list either caller. These two settings therefore work in the same requests:

```json
"allowed_callers": ["code_execution_20260120"]
```

```json
"allowed_callers": ["code_execution_20260521"]
```